A company with no data analysis skill yet needs its schemas discovered, key questions answered and a first skill generated with reference files. A company that already has one needs it loaded, probed with targeted questions and extended with new or updated reference files for a domain. The first job is Bootstrap Mode and the second is Iteration Mode, the two modes of data-context-extractor, a skill in the Data Analyst plugin of Anthropic's anthropics/knowledge-work-plugins repository.